Consider a service that sends Claude API requests concurrently and wants to pre-warm its cache beforehand. Its developers need to know how timing works for concurrent requests, what pre-warming rejects, how long a cache lasts and what would invalidate it. They will probably want the pricing benefits and some implementation examples as well. Each of those topics falls under prompt caching and is treated at `https://platform.claude.com/docs/en/build-with-claude/prompt-caching.md`.